Reading a Managed Agents thread through the Claude API beta yields several kinds of information. In the example, identifiers come in `id`, `session_id`, `parent_thread_id` and `workflow_run_id`. Timestamps come in `created_at` and `updated_at`, with `archived_at` set to `null`. The agent is described in `agent`, timing in `stats`, and token counts and cost in `usage`. The fields `status` and `type` complete the object. These twelve names form the top level of the example 200 response from Get Session Thread.